The rule table at a furniture auction marketplace has a row for every team and every kind of app, but some requests match no row and fall off the end of the function. The table runs in the company's AI security server, which returns allow or deny verdicts for Inference hooks, a feature available only to Claude Enterprise organizations.

Two request fields need an explicit default policy for when they are null or absent. For `actor.groups`, that state means the user's groups aren't known, and it must never be read as an empty list, which means the user is in no groups. For `source.client`, it means the app isn't known or is none of `"mobile"`, `"desktop"`, `"web"`, `"cli"`, or `"ide"`.

```python
groups = frame["actor"].get("groups")
client = frame["source"].get("client")

group_policy = "default" if groups is None else "by_group"
client_policy = "default" if client is None else "by_client"
```